What the first-party Claude API's retention policy says about your data also holds on one AWS offering, so a team that knows the policy has no second one to learn. To add zero data retention (Legacy ZDR) there, the team asks its Anthropic account representative, because the arrangement is provided on request. The offering in question is Claude Platform on AWS. It should not be confused with Amazon Bedrock, where the cloud provider processes the data and its own policies describe the equivalent controls.